Right, title, and interest in work submitted to Anthropic's k12-teacher-skills project stay with the Contributor who submitted it, apart from a license. That license goes to two groups: Anthropic, PBC itself and those who receive software that Anthropic distributes. Everything outside that license is reserved by the Contributor. The provision establishing this sits in the introductory terms of the project's Individual Contributor License Agreement, version 2.2.